# A conversation about exporting the Security posture page

**Mira:** I want a spreadsheet that mirrors the Security posture page. Can the Compliance API's `security_posture` endpoint give me the same product groups?

**Dev:** No. Each control entry has `section`, the only grouping field, and the page doesn't derive its groups from sections alone. I can count per `section`, but you'll see different rows.

**Mira:** Will each control at least show the same result?

**Dev:** Not always. Take an automatic control whose check fails while a Completed attestation is in effect. The page shows Passed, and the API gives `rating` `failed`. Our failed count can come out higher and our passed count lower. Also, `failed` covers controls attested as Failed (`control_failed`), and `passed` covers accepted risks in effect, which have `status` `failed_check_accepted_risk` or `attested_accepted_risk`.

**Mira:** Suppose I open the page right after your export.

**Dev:** Both evaluate every control again. A setting can change in between, or one of them can fail to read a setting that the other reads.

**Mira:** For accepted risks, I'd like a column with the person's name.

**Dev:** That needs a key with `read:org_audit`, or `read:compliance_org_data` plus `read:compliance_user_data`. Then `attested_by` holds a user ID, the same `user_id` as the `actor` on the attestation activity. I look up names and email addresses with List organization users, which covers current members.

**Mira:** And a column for their comments?

**Dev:** It would be empty. Every `comment` is `null`, including ones visible on the page. `comments_status` is `not_enabled`, meaning the endpoint doesn't return comments for the organization, or `not_permitted` when the key has neither `read:compliance_user_data` nor `read:org_audit`, which blanks `attested_by` too. A blank cell would wrongly suggest that no comment exists.